A solar installer's quoting tool reaches Claude through Amazon Bedrock today, and management is weighing a move to Google Cloud or Microsoft Foundry. The lead developer has logging and timing code that runs around every request, and she asks whether that approach ties the team to one provider or is still experimental somewhere.

Her code uses Anthropic SDK middleware, the hook that runs before the HTTP client sends a request and after it receives the response. The feature is stable on all of these platforms:

- Claude API
- Amazon Bedrock
- Amazon Bedrock (bedrock-runtime)
- Claude Platform on AWS
- Claude Models on Google Cloud (Anthropic managed)
- Claude Models on Google Cloud (Google managed)
- Microsoft Foundry

Both destinations under discussion appear on that list, including both ways of running Claude models on Google Cloud, so middleware remains available at stable status after either move.